Running sandboxes get stopped when you reapply the idle cleanup limit to self-hosted Claude Managed Agents on Docker Compose after a rollback. The procedure accounts for this with a pause between its first and last steps: change `CMA_SANDBOX_WORKSPACE_KEEP` in the running release's `.env`, hold off until there are no running sessions, and then apply the setting. The step that stops the sandboxes is the final command, `docker compose up --build -d`.